**Q: Someone told me the Enterprise Search plugin can summarize either today or the whole week and will flag where I was mentioned. True?**

True. The digest command in Anthropic's Enterprise Search plugin, from the knowledge-work-plugins repository, takes one of two options. `--daily` reports what happened today across all connected sources, and `--weekly` produces a weekly rollup grouped by project or topic.

```
/enterprise-search:digest --daily      # What happened today across all sources
/enterprise-search:digest --weekly     # Weekly rollup grouped by project/topic
```

A digest highlights three things: action items, decisions and mentions of you. It also groups activity by topic so that you can skim for what matters.